Rafael works on an API server and attaches the sibling command-line repository by starting Claude Code with `--add-dir ../cli`. Both repositories have a checking procedure in a folder called `verify`. Typing `/verify` always runs the server's version, and he can't find the other one.

Each procedure is a skill, a folder with a `SKILL.md` file. Claude Code gives an added directory's skill a prefix when its folder name clashes with an enterprise, personal, or project skill, or with a skill in a directory added earlier. The form to type at the prompt is `/<prefix>:<skill-name>`:

```text
/verify        runs the project's skill
/cli:verify    runs the skill from ../cli
```

The `/` menu lists the skill under its prefixed name, so Rafael can look it up there. The prefixed name requires Claude Code v2.1.309 or later.